`cosign verify-attestation --type slsaprovenance1` checks provenance for a Claude Enterprise MCP tunnel release, and `cosign verify` checks the signature. With cosign 3 or later, both run on the chart and both images. Fill the placeholders with digests from the MCP tunnel releases page.

```bash
(
  set -- \
    --certificate-identity-regexp '^https://github\.com/anthropics/(mcp-gateway|tunnel)/\.github/workflows/publish\.yml@refs/heads/main$' \
    --certificate-oidc-issuer https://token.actions.githubusercontent.com
  for REF in \
    us-docker.pkg.dev/anthropic-public-registry/charts/tunnel@<chart-digest> \
    us-docker.pkg.dev/anthropic-public-registry/images/tunnel-gateway@<gateway-digest> \
    us-docker.pkg.dev/anthropic-public-registry/images/tunnel-client@<client-digest>
  do
    cosign verify "$@" "$REF" > /dev/null &&
      cosign verify-attestation --type slsaprovenance1 "$@" "$REF" > /dev/null &&
      echo "Verified $REF" || exit 1
  done
)
```